**Four mistaken beliefs about thinking on Claude Platform**

Thinking is the step in which Claude reasons through a problem before giving its answer. These assumptions about it lead to wrong code or wrong plans.

**"Only some Claude models can think."** All Claude models offer thinking. The differences lie elsewhere: a model may have it on or off by default, and each model accepts its own set of values for the `thinking` field.

**"Any Messages API request can switch it off."** The setting `thinking: {"type": "disabled"}` turns thinking off only where the model accepts that value, and only a few models allow thinking to be turned off. Code that shares one request template across models should confirm support for each model first. Lowering effort, the setting that governs how readily and how deeply Claude thinks, is the better first step.

**"An agent definition takes the same `thinking` field."** In Managed Agents no such field exists on the agent. Thinking there is permanently on, and Managed Agents decides its configuration. A developer tunes it by setting effort on the agent's model, and a session reports thinking with an `agent.thinking` event that has no text.

**"Using thinking rules out zero data retention."** Thinking is eligible for zero data retention (ZDR). The eligibility applies to the `/v1/messages` endpoint used with `thinking`, and restrictions apply to the models designated as Covered Models, so an organization that uses ZDR should check whether its model is one of them.